**Next steps in the Zoom plugin's customer support co-browsing guide**

The Zoom plugin's customer support co-browsing guide closes with five ordered next steps for building on the Zoom Cobrowse SDK. The first is to review the Get Started Guide. The second is to set up the auth server using JWT authentication, where JWTs are the signed tokens issued to customers and agents. Integrating the customer page comes third, deploying the agent portal comes fourth, and testing privacy masking is fifth.